A market research product has two halves: a chat panel built on the Messages API, and a long-running research assistant built on Claude Managed Agents. After labeling traffic by client firm, the developer goes looking for the assistant's requests in the Claude Console and finds only the chat panel's.

Two platform behaviors apply here. User profiles attribute a request to an end customer through a `uprof_` ID, but Claude Managed Agents sessions ignore user profile IDs. Supplying one does not attribute the session to the client firm. Separately, the Logs page in the Claude Console doesn't list Claude Managed Agents requests, so their absence there is expected.

The chat panel works normally. Its Messages API requests carry the `anthropic-user-profile-id` header, and those from the last 30 days appear on the Logs page with the ID shown as **User profile**.